An Inference hooks file check (beta, Claude Enterprise) doesn't run on files that the Claude app sends as text. The app can read a plain text or code file itself and send the text with the message, which it usually does in the unified Claude experience. Pasted text and voice text travel the same way. Such text can be stored before the organization's AI security server answers. If the app also uploads a copy of the file, denying the copy might not stop the text.